An admin looking at the Claude GitHub App's permissions will see a set that is broader than read-only, because other Claude features share that app and its permissions. The narrower rule applies inside a review by Code Review, the Team and Enterprise feature in which Claude checks GitHub pull requests. There, the repository can only be read, and no commits are pushed.